Applications running outside your Kubernetes cluster would send the server API key unencrypted if they talked straight to a self-hosted Claude Managed Agents server, because it speaks only plain HTTP on port 8400. TLS therefore has to be in place before such clients connect. You provide it with a load balancer or ingress in front of the `cma-server` Service. An external `curl -s https://<host>/cma-server/healthz` verifies the result, and the health path `/cma-server/healthz` answers with `{"status":"ok"}`.